In a database-maintenance agent's dashboard, an admin sees that the server blocked a cleanup command. The developer adds an Override button that sends an approval for the blocked call, and each click comes back as a 400.

Such calls can't be approved through the confirmation flow of Claude Managed Agents. Under the `auto` permission policy (`{ type: 'auto' }`), the server may deny a tool call itself. The tool-use event then has `evaluated_permission === 'deny'`, with `evaluation.evaluated_permission.reason_code` set to `'high_risk'` or `'indeterminate'`. These calls never wait for the client: the agent gets an error tool result and the session keeps running. Sending a `user.tool_confirmation` for one is a 400.

The dashboard should drop the Override button for denied calls and can display the reason code instead. Allow and Deny buttons belong only on events with `evaluated_permission === 'ask'`.